**Signing in through the company gateway without a terminal**

Mateo is a product designer who edits front-end code in VS Code and rarely opens a command line. His company provides Claude through a Claude apps gateway, and the setup notes he inherited told him to open a terminal to sign in. He had been asking an engineer to do that part for him.

The chat panel handles it now. Claude Code 2.1.316 (October 31, 2026) added sign-in to a Claude apps gateway from the VS Code chat panel, with no terminal needed.

Mateo opens the Claude Code chat panel in VS Code and signs in to the gateway from there. The addition was specific to VS Code and arrived in 2.1.316, so his team updates the setup notes to drop the terminal step for VS Code users on that version or later.